**`browser_state`: one extra block for browser use members**

`browser_state` is a content block that can appear in the `tool_result` answering a browser use member call on the Claude API. Such a result may hold `text` and `image` blocks and add a single `browser_state` block to them. The toolset's tab-management members are a special case: their results consist of the `browser_state` block alone. Computer use member results are limited to `text` and `image`.